Opening `platform.claude.com/spending/cost` shows an organization's cost in the Claude Console, and `platform.claude.com/spending/api-usage` shows its usage. When those views don't go deep enough, similar historical data can be retrieved by code, in granular form, and analyzed further. For Claude Console organizations, one interface that supplies it is the Usage and Cost API, which is legacy; new integrations should use the beta Usage and Cost Analytics API.